**Short version, please: what is allowed to come right after a turn-scoped system message?**

An `assistant` turn, another system message or the end of the array, but never a `user` message, which returns a 400 error. In the Claude Messages API, a system message with `clear_at: "next_user_message"` (beta header `mid-conversation-system-clear-at-2026-08-21`) follows the same placement rules as any system message that carries content, and consecutive system messages are judged as a group. The rules hold whether the message still renders or has been cleared, so an assistant turn must separate it from the next user message.

For tool loops, collect all of a round's results in one user message and put the reminders after it:

```text
assistant: tool_use, tool_use
user:      tool_result, tool_result
system:    reminder (clear_at: "next_user_message")
assistant: next turn
```